**Could an agent corrupt a read-only memory store for everyone by running `sed -i` through `bash`? We're on self-hosted sandboxes with Claude Managed Agents.**

It can't affect the shared store that way, though the command itself will go through. For a store attached with `access: "read_only"`, the `write` and `edit` file tools refuse changes, but the `bash` tool isn't blocked from modifying the downloaded copy under `/mnt/memory/`.

What `bash` changes is only the local copy in that sandbox. The `EnvironmentWorker` uploads nothing from a read-only store, so other sessions never receive the edit. The modified file lasts until the next remote change to it arrives, which overwrites it. Until then, that one session is working with an altered local file that differs from the store on Anthropic's side.